Trust among clinical abstractors, the trained people who turn patient records into registry-ready data, was built through transparency, according to Anthropic's April 2026 article on Carta Healthcare. For each extracted data point, an abstractor sees both the evidence behind it and the rationale Claude gave. That lets the abstractor check the finding and apply clinical judgment instead of simply taking the output as given. The Carta Healthcare platform that works this way is Lighthouse.